**A colleague told me that Anthropic's "Startup Builds: Getting Started with Loops" webinar boils building a Claude Code loop that actually finishes down to three things: a definition of done, a budget and a checkpoint. Is that right?**

Your colleague has it right. Among the things that the webinar says attendees will learn is "How to build a loop that finishes: define done, set a budget, add a checkpoint." Defining done means stating what done means for the job that the loop is doing. Anthropic's description says these steps are taught by building a working loop live during the session, which Mark Nowicki of Anthropic's Applied AI team leads. The webinar is available on demand on claude.com.